`ZoomVideo` and `WebVideoSDK.default` are the two globals for the Zoom Video SDK, and the delivery method decides which one applies: `ZoomVideo` with npm, `WebVideoSDK.default` with a CDN (content delivery network). The Video SDK runbook in the partner-built Zoom plugin of Anthropic's `knowledge-work-plugins` repository notes this difference. It also advises that CDN/module setups guard against SDK-load race conditions.